**Q: I'd like to choose the folder where Claude Code keeps its plan files. Separately, can I trace a commit or pull request back to the web session that produced it?**

Claude Code 2.1.9 addressed both. It added the `plansDirectory` setting, which customizes where plan files are stored, so that is the setting to use for choosing the folder.

For tracing, version 2.1.9 added session URL attribution to commits and PRs created from web sessions. The attribution was specified for web sessions: a commit or pull request created from one is attributed with that session's URL.